Diagnosing slow replies in an interactive product built on a language model like Claude means looking at several possible influences. Network conditions can play a part, as can hardware capabilities, model size, and how complex the prompt and the response are. Fast response times are crucial for chatbots, real-time applications and other interactive uses. The quantity in question, the delay from sending a prompt to getting its output, is called latency.